A ten-second pause sits in the middle of Viktor's UI test, placed there to give a tool's embedded panel time to load. On fast runs it wastes time, and on slow runs the screenshot is still blank, with no clue as to whether the panel was late or broken.

The MCP Inspector's Apps screen, which displays MCP Apps (tools that carry a UI widget), exposes a stable automation contract, and automation should poll its attributes instead of sleeping. The element to watch is `[data-testid="apps-form"]`, and its attribute `data-app-status` moves from `idle` to `loading`, then ends at `ready` or `error`.

Viktor replaces the pause with a poll on that attribute. At `ready` the test takes its screenshot. At `error` it reads `data-app-error`, which carries the reason, and reports that text as the failure message.